# Worked example: reading a Get Service Account response

An administrator wants the details of one service account in the Claude API. A service account is a named identity in the administrator's organization that stands for something other than a human. With an OAuth access token scoped to `org:admin` (an Admin API key would not be accepted), the administrator calls `GET /v1/organizations/service_accounts/{service_account_id}`, which retrieves a single account by ID.

The endpoint returns a `ServiceAccount` object. An example 200 response is:

```json
{
  "id": "svac_01SDCCSbTxrXDpWc1phhtcfK",
  "archived_at": "2019-12-27T18:11:19.117Z",
  "archived_by_actor_id": "archived_by_actor_id",
  "created_at": "2024-10-30T23:58:27.427722Z",
  "created_by_actor_id": "created_by_actor_id",
  "description": "description",
  "name": "ci-deploy-bot",
  "organization_role": "admin",
  "type": "service_account",
  "updated_at": "2024-10-30T23:58:27.427722Z",
  "updated_by_actor_id": "updated_by_actor_id"
}
```

The eleven fields in this example sort into two groups.

Five of them describe the account: `id`, `name`, `description`, `organization_role` and `type`. Here the name is `ci-deploy-bot`, the role is `admin`, and the type is `service_account`.

The other six form three pairs, each matching a timestamp with an actor ID:

- `created_at` goes with `created_by_actor_id`.
- `updated_at` goes with `updated_by_actor_id`.
- `archived_at` goes with `archived_by_actor_id`.

Both `created_at` and `updated_at` show `"2024-10-30T23:58:27.427722Z"` in this example, which illustrates how the timestamps are written. Values such as `"description"` and `"created_by_actor_id"` simply repeat their field names as stand-ins.